Before approving a new tool for her machine learning group, an engineering manager wants an itemized list of what it contains, so she can compare it with the work her people already do by hand. For the Hugging Face Skills plugin in the Claude marketplace, the count is 8 specialized skills. They are model training, dataset creation and management, model evaluation, compute job execution, experiment tracking with Trackio, research paper publishing, reusable tool building, and Hub operations via the HF CLI, which is Hugging Face's command-line interface. She can match each one against a task on her team. The engineer who logs runs would look at the Trackio skill, and the one who launches batch work would look at compute job execution. All eight come in the same plugin, which needs a Hugging Face account and an HF_TOKEN.